**Q: My Claude Code mod polls CI on a timer. When a check fails, can it get Claude to actually do something about it instead of just showing a status line?**

Yes. A background job in a Claude Code mod can start a turn by submitting a prompt through the mods API, the `$` object every hook receives:

```javascript
$.prompt.submit({ text: 'The CI checks are failing. Please look into it.' })
```

By default, Claude reads your text after a sentence that names your mod as the sender. If you want the text delivered as the user's own words, with no such sentence in front, add `asUser: true`:

```javascript
$.prompt.submit({ text: 'Look into the failing CI checks.', asUser: true })
```

Calls like `$.ui.status` and `$.ui.toast` only show the user something. `$.prompt.submit` is the call to use when the finding needs Claude's attention.